After two long meetings, a customer support team has written down one big goal for the year. Its manager has five AI agents in the team channel and wonders whether all five should start pitching new projects.

Probably not, according to Anthropic's article "Building effective human-agent teams." The article calls such an ambitious, wide-reaching goal a north star. Once it is clearly articulated in writing, humans share it with the agents on their team. Then the humans choose, and explicitly name, which agents can proactively recommend new workstreams toward that goal. The reason given is that it is unlikely every agent on the team has the prerequisite skills and trust to suggest work successfully. Following that practice, the manager would share the goal with her agents and state by name which of them may propose new work.